**`claude plugin eval init --bare`**

The `--bare` form of `claude plugin eval init` writes a blank template case for a Claude Code plugin and runs nothing:

```bash
claude plugin eval init --bare first-case
```

This creates `evals/first-case/` with a placeholder `prompt.md` and one placeholder grader, `graders/criteria.md`. Fill in the files, then run `claude plugin eval .` from the plugin root. The template is for writing a case manually; the recommended path is plain `claude plugin eval init`, which has Claude write the cases.